**Claude models with a 128K maximum and their batch ceilings**

Claude Opus 5.5, Opus 5, Opus 4.8, Opus 4.7 and Opus 4.6, Claude Sonnet 5.5, Sonnet 5 and Sonnet 4.6, and Claude Haiku 5.5 each allow up to 128K output tokens. In batches, the extended output beta lifts that figure to 300K. Claude Fable 5.2, 5.1 and 5 and Claude Mythos 5.2, 5.1 and 5 share the 128K maximum, but no batches beta ceiling is listed for them.